**The names in `secrets.env` don't match the ones in the Kubernetes Secrets for self-hosted Claude Managed Agents. What maps to what?**

`secrets.env` is a temporary file with two values:

```bash
cat > secrets.env <<EOF
PG_PASSWORD=$(openssl rand -hex 32)
UPSTREAM_KEY=sk-ant-...
EOF
chmod 600 secrets.env
```

Open it in an editor and replace the placeholder `sk-ant-...` with your Claude API key. After you run `source secrets.env`, the values go into two Secrets in the namespace `cma-server` under new names:

- `PG_PASSWORD`, the generated database password, becomes `PGPASSWORD` in `cma-server-db`.
- `UPSTREAM_KEY`, the key that the server uses for model calls, becomes `ANTHROPIC_API_KEY` in `cma-server-upstream`.

Once the Secrets exist, delete `secrets.env`. The `cma-server-db` Secret keeps the database password.